**Checking Claude's disk usage on a device**

A user who wants to see how much disk space Claude takes up in Claude Desktop on third-party (3P) has a typed route and a settings route. The typed route is `/storage`, entered in the message box in either the Claude or the Code tab. The settings route is the **Manage** button beside **Storage** under **Settings > Desktop app**. Both lead to the **Storage** window, which is available from Claude Desktop version 3.6556.1 onward.